**`Authorization` header handling in a Claude Tag gateway**

The `Authorization` header on a request from Claude Tag holds Claude's identity token, and your gateway (the service between Claude and your internal systems) must never forward that token downstream. Replace the header with your own credential. Treat the request's path as untrusted, and add the credential only after two checks: that the exact address you're about to call still points at your own service, and that the service will read it as a route the agent, Claude's identity in one Slack channel, may use.